Changing a Claude artifact can be as simple as telling Claude what to alter. If the artifact started from a template, hands-on editing is also possible: you can move elements around a design canvas, rework a slide, or type straight into a doc, with updates appearing live. When only one passage of a doc or Markdown document needs work, highlighting it saves you from explaining its location. After selecting the text, click "Edit with Claude" and enter the request, and the change lands at that spot.